**Five mistaken beliefs about thinking on Claude Platform**

Thinking is Claude's reasoning, returned in `thinking` content blocks. Each belief below leads to a bug or a wrong plan.

**"The answer is always in `content[0]`."** When a response includes thinking, position zero holds a `thinking` block, and that block has no `text` field. Filter by `type` and read the `text` blocks.

**"The highest effort forces Claude to think."** Adaptive thinking lets Claude skip reasoning on a request it can answer directly, and there is no effort level at which a block is certain. Higher effort is still the right adjustment for requests that needed more reasoning.

**"An empty thinking block is corrupt and can be discarded."** A signature makes an empty block valid, and it goes back to the API the same way as other blocks. Claude Opus 5.6 and Claude Sonnet 5.6 can produce one with `display` set to `"summarized"`, even when the response finishes normally. The stop reason tells whether a refusal or the output limit interrupted the reasoning.

**"Some parameter makes summaries stream sooner."** On Claude Opus 5.6 and Claude Sonnet 5.6, a summary arrives only once the reasoning has ended, whatever the request contains. Leave the stream open. If a client or proxy times out in the meantime, raise its timeout or restart its timer at each event.

**"Thinking is experimental outside the Claude API."** It has stable status on the Claude API, Amazon Bedrock, Amazon Bedrock (bedrock-runtime), Claude Platform on AWS, Microsoft Foundry, and Claude Models on Google Cloud in both the Anthropic managed and Google managed forms. It is also eligible for zero data retention (ZDR), with restrictions for Covered Models.